**A colleague told me the Pennylane connector for Claude needs a paid Pennylane plan. Is that true, and does paying give me access to more data?**

Your colleague is right. Access to the Pennylane connector for Claude is limited to the paid plans of the Pennylane accounting platform, namely Essentiel and above. A second limit applies alongside the plan requirement: access follows each user's existing permissions. Being on Essentiel or a higher plan therefore makes the connector available, and what Claude can read through it is still only the data that your own Pennylane login is already allowed to see.